# Design note: issuer settings that govern which JWTs the Claude API accepts

With workload identity federation, an organization registers an external OIDC identity provider as a federation issuer and trusts it for the RFC 7523 jwt-bearer grant. The signed JWTs presented in that exchange are called assertions. Three settings on the `FederationIssuer` object are tied to specific JWT claims, and the Update Federation Issuer endpoint can change each of them and returns the issuer object.

| Setting | Claim | Rule |
|---|---|---|
| `issuer_url` | `iss` | The two values must match exactly. |
| `max_jwt_lifetime_seconds` | `iat`, `exp` | The spread from `iat` to `exp` may not exceed the setting. |
| `check_jti` | `jti` | The boolean decides whether single use is enforced. |

**`issuer_url` can do two jobs.** A new value always replaces the string that `iss` is compared with. For a discovery-mode issuer that has no `discovery_base`, Anthropic also fetches the OIDC discovery document and the signing keys from this URL. Editing it on such an issuer therefore repoints the JWKS source too.

**The lifetime limit depends on both timestamps.** Allowed values are 1 through 176400 seconds, up to 49 hours. With a setting of 3600, for instance, `exp` can be at most one hour after `iat`. Every assertion has to include `iat` and `exp`, and one that omits `iat` is rejected.

**Replay protection is conditional.** JTI single-use enforcement applies only when the assertion carries a `jti` claim. An assertion with no `jti` is accepted without that enforcement even when `check_jti` is `true`. The two settings treat a missing claim differently: no `iat` means rejection, while no `jti` means acceptance.